**Q: Since the Cloud Storage bucket sits in our own Google Cloud project, my analysts can open the Sealed Safety Data and look through it, right?**

No, owning the bucket doesn't make that data readable. Enterprise Frontier Safeguards (EFS) is in beta, and its customer-owned storage feature on Google Cloud Storage keeps a workspace's Sealed Safety Data in a bucket in your own cloud account. That decides where the data is kept, but your team can't read Sealed Safety Data. Don't plan analysis work around its contents. Setup still happens on your side: check your Google Cloud organization policies, create and test the bucket, and then use it in a workspace.